A developer at a property-management startup has a Kubernetes cluster ready for a maintenance-ticket agent. Her account can only deploy into a single namespace, and she wonders what else to gather before she starts.

Installing self-hosted Claude Managed Agents needs broader permissions than that. The install creates namespaces, Roles and a ClusterRoleBinding, so it takes cluster-admin rights or the equivalent. She requests those first.

Beyond the cluster, she collects four things. The first is PostgreSQL 16 or later that the cluster can reach. The second is a registry that the cluster can pull from, because she builds the images herself. The third is a Claude API key, which the server uses for model calls, although another inference provider is possible. The last is a set of tools on her own machine: `helm`, `kubectl`, `docker buildx`, `openssl` and the `ant` CLI.